**My long Messages API calls to Claude sometimes fail with `timeout_error`. Oddly, the status is 504 on some and 500 on others. Are these separate problems?**

Both are timeouts. A 504 `timeout_error` means the request ran out of time during processing. The Claude API also sends that error type with other status codes, and one example is a 500 returned when a request reaches the server's time limit before the response has started.

Because of this, detect timeouts by looking for `timeout_error` in `error.type` and not only for status 504. For the underlying issue, switch your long-running Messages API requests to the streaming Messages API, which is the recommended approach for them.